`limit` sets the largest number of activities that one response from the Activity Feed of Anthropic's Compliance API can hold. Its default is 100, and the highest allowed value is 5,000. Activities are ordered newest first. When two activities share the same `created_at` timestamp, their activity IDs decide which one comes first.